# Cut short or broken? Reading incomplete output in a streamed tool run

Incomplete output from Claude means different things depending on what was being written. This passage covers the Anthropic Python SDK with eager input streaming, the setting (`eager_input_streaming`) that sends a tool's input as it is generated. Enabling it also ends server-side validation of that input.

Incomplete prose is the simple case. If Claude's text answer is truncated under the streaming tool runner (`client.beta.messages.tool_runner` with `stream=True`), that answer is the final message of the run.

An incomplete tool input needs more care, because the SDK parses it tolerantly and most defects raise nothing.

| Defect in the input | What the parser does | What the application does |
|---|---|---|
| Truncated | Returns a partial object | Checks `stop_reason == "max_tokens"` |
| Malformed JSON | Can return a silently truncated object | Validates the parsed input before running the tool |
| Impossible to parse | Raises `ValueError` | Catches it around the stream iteration |

Only the last row announces itself. Under the runner, such input is never handed to the tool function. The exception appears while the turn's stream is being iterated, so the application wraps the whole `for ... in runner` loop and starts a fresh runner from a history that it copied along the way.

Consider the first row in an application that copies history this way. Suppose a `write_file` call runs out of tokens partway through `contents`. The turn's `stop_reason` is `max_tokens`, which is neither `tool_use` nor `pause_turn`. The application therefore stops and does not call `runner.generate_tool_call_response()`, because that method executes the tools and is reserved for turns that ended with one of those two values.